**Q: I use Claude Code with my personal Claude Pro subscription. Does Anthropic's "we don't train on your inputs or outputs by default" statement for businesses cover me?**

That particular statement is written for Anthropic's commercial products, such as Claude for Work and the Anthropic API. Claude Pro is a consumer product, as are Claude Free and Claude Max.

Using Claude Code does not move you into the commercial category. When an account on Claude Free, Pro or Max uses Claude Code, it falls under the consumer products. Anthropic covers model training for those plans in a separate Anthropic Privacy Center article, and that article is the one to read for your Pro account, both for chats and for Claude Code.